The Whimsical plugin for Claude, which creates and edits diagrams and docs, has a separate edit tool for each of several content types. Its Claude marketplace listing shows `edit_board`, `edit_doc`, `edit_mindmap`, `edit_sequence_diagram`, `edit_flowchart` and `edit_wireframe`. The names correspond to boards, docs, mind maps, sequence diagrams, flowcharts and wireframes, and these six tools are part of the 24 in the listing.